`experimental.evals` in a Claude Code plugin's `plugin.json` manifest names the directory that holds the plugin's eval cases when that directory isn't the default `evals/`. It takes a path or an array of paths relative to the plugin root. The command-line option `claude plugin eval --eval-dir` overrides it. The key belongs to the `experimental` object, whose manifest shape may still change.